**Picking a permission level for a teammate in a Claude project**

Suppose a teammate should read a shared classic Claude project's instructions, knowledge, and contents and chat in it without changing anything. On a Team or Enterprise plan, that calls for the "Can view" level. If the teammate instead needs to change the instructions or knowledge, manage who is in the project by adding or removing people, or update member settings, the right level is "Can edit".